An agent built on the Claude API may pay for cached tokens, web searches and code execution, and may send part of its work as batches. Each of these surfaces through a different grouping of the Usage and Cost Analytics API's cost report, `GET /v1/organizations/analytics/cost`. Tool and session charges appear as `web_search`, `code_execution` and `session_usage` rows with `group_by[]=cost_type`. The cache split in dollars comes from `group_by[]=token_type`. Batched traffic becomes visible with `group_by[]=service_tier`, unless the organization is on Claude Enterprise, where no service tier split exists.